After a storage change, older files on a self-hosted Claude Managed Agents server either keep working or start failing with status `500`, and the type of the previous Files API store decides which. Failures that last until the operator switches back point to a directory, the store type available to servers on one host. Files that remain readable were in a bucket, and that holds only while the server retains access to it. The Files API is in preview on self-hosted servers.